To start Claude inside a Google Docs, Sheets or Slides file, a user first opens the file and then makes three choices in order: Extensions, followed by Claude, followed by Open Claude. That sequence works after the add-on has been installed, and the add-on it launches is Claude for Google Workspace, a beta product from Anthropic.